**Q: I just got added to an incident channel where someone else set up Claude using Anthropic's oncall-kit. Do I have to clone the repo and read everything before my first shift?**

No. The anthropics/oncall-kit GitHub repository includes ONBOARD.md, a one-page guide written for exactly your situation: an engineer who has joined a channel with a Claude on-call agent and didn't set it up. Everything that page describes works from the channel itself, such as reading diagnoses, challenging them in the thread and asking the agent questions. In its words, "you never need to open this repo unless you want to." The repository is there if you get curious, but working in the channel doesn't depend on it.